A pharmacologist planning animal studies has two questions about her team's shortlisted designs. Could they also stick to a closely related protein that they must leave alone, and might they work on the animal versions of the target? Binder Gauntlet, the Claude Code skill for miniprotein binder design in anthropics/life-sciences, handles these as selectivity and species cross-reactivity.

Its guide says to add a counter-target, a close homologue that the binder must avoid, along with the orthologues that her animal models need. She then asks Claude to refold every shortlisted candidate against each one. The results go in section 3 of the validation dossier, the document that records the checks on the panel. She should budget for the compute, because each extra chain adds roughly one screen's worth of jobs. These remain predictions, and the guide says an assay is the first point at which anyone can say a design binds.